**Q: Can people keep talking to Claude while my MCP App stays on screen, or does it scroll away with the chat?**

Use the side panel display mode for that. An MCP App is an interactive interface that appears in Claude's conversational flow, and the side panel holds it open next to the conversation on web and desktop. The user types follow-ups in the chat and sees the app change alongside it.

Don't assume it's always there. Some organizations and some conversations don't have the side panel. In those cases, a fullscreen request triggered by a click or key press in your app opens the app full screen instead, provided Claude offers that mode, so make sure your layout holds up in both placements.